**When a Claude Code sandbox change needs an admin**

Sometimes the fix for a blocked `/sandbox` change in Claude Code belongs to an admin. Suppose a developer tries to adjust Bash sandboxing and gets `Sandbox settings can't be changed here`. The cause may be that managed settings define `sandbox.allowUnsandboxedCommands`, `sandbox.autoAllowBashIfSandboxed`, or `sandbox.enabled`, and in that case an admin has to make the change to those keys. The developer can recognize the situation by running `/status`, whose **Setting sources** line lists `Enterprise managed settings`.